**Q: My understanding is that the P&L example in Anthropic's Small Business plugin begins with a few numbers compared to last month and then turns them into prose for the owner. Have I got that right?**

That's right. The worked example in the month-end-prep skill starts from March 2024 key figures set against February. Revenue is USD 18,400 (Feb: USD 15,200), +21% month over month. COGS, the cost of goods sold, is USD 7,360 (Feb: USD 5,776), giving a gross margin of 60% (Feb: 62%). Net income is USD 4,150 (Feb: USD 3,100), up 34%. A short list of drivers accompanies them: a spring collection launch, higher beeswax costs and higher Shopify fees. These inputs become a plain-language narrative that addresses the business owner as "you."